A backend developer named Tomás has cloned a project to fix a small bug, and out of habit he reaches for `jest` to check his change. He also can't find any end-to-end checks in the folder.

The project is anthropics/claude-code-action, the repository for Claude Code Action, and its runtime is Bun, not Node. Its CLAUDE.md says to use `bun test` rather than `jest` and lists four development commands:

```bash
bun test                # Run tests
bun run typecheck       # TypeScript type checking
bun run format          # Format with prettier
bun run format:check    # Check formatting
```

The end-to-end checks are missing for a reason. The tests in claude-code-action are unit tests, and integration testing happens in a separate repository named `install-test`. A passing `bun test` therefore tells Tomás about the unit tests only.